Recording a buyer's choice raises no purchase order and sends nothing to suppliers, and the confirmation says so: "No purchase order has been raised and nothing has gone to any supplier." Award and regret notes are drafted only when requested, one for each supplier and each through the outbound check, and the winner's name and price stay out of a regret note. On the Open work page, the `## Sourcing events` block moves to status `decided` and the selection record is saved as `sourcing/<event-id>/decision.txt`. These steps belong to Claude for Manufacturing's supplier-quote-request skill.